**Reading a Spec-Building Prompt: Phase 1 of "How We Claude Code"**

"How We Claude Code" is a workshop sample in Anthropic's GitHub repository anthropics/cwc-workshops. It walks through an AI-assisted product development workflow in three phases, and the first of them, exploration, begins with a prompt stored at `how-we-claude-code/phase-1-exploration/PROMPT.MD`. The request runs to one sentence:

```
I want to build a bill-splitting app, can you help me brainstorm with me on who the audience is, and then interview me in-depth using the AskUserQuestion tool about what to build, focusing on  pulling out any ambiguities to create a spec.
```

The sentence opens with the user's idea, a bill-splitting app, and closes with the desired result, a spec, meaning a written product specification. The words in between describe how Claude should get from the idea to that document.

Two activities are requested, and the phrase "and then" fixes their order. Audience comes first: Claude and the user brainstorm together about who the app is for. An in-depth interview follows, in which Claude questions the user about what should be built.

The interview carries two further instructions. One concerns method, since the prompt names the AskUserQuestion tool as the way Claude is to put its questions to the user. The other concerns emphasis, since Claude is told to concentrate on drawing out anything ambiguous so that a spec can be created.

According to the workshop's README, this phase is "an interview-driven brainstorm" whose output is a product spec for a no-account, link-based bill-splitting app. The README also notes that the sample is not maintained and does not accept contributions.